Devon, an operations director, is weighing whether an upgrade to his screen-operating agents is worth scheduling. He wants numbers from someone who has already switched, and he wants to know whether they had to rewrite their prompts.

Anthropic's announcement of general availability for computer use on the Claude Platform quotes one customer on this. Computer use lets an agent click, type, and scroll from a screenshot, and the updated tool allows several actions per turn. The customer said: "Our agents work inside healthcare and insurance systems that have no API. On the new computer use tool, our longest claims workflow went from 32 minutes to 13, cost per task fell about 30% across every workflow we tested, and completion hit 100%, with no changes to our prompts." These figures are that customer's report about its own tested workflows.